**Upgrade, downgrade and round trip: response status**

Upgrade, downgrade and round trip are three ways of changing models inside a Claude API conversation that replays `thinking` blocks from earlier turns. An upgrade moves to a newer model, a downgrade moves to an older one, and a round trip leaves a model and later comes back to it. As of 2026-09-03, all three return HTTP 200. This was observed with `claude-opus-5`, `claude-opus-5-5`, `claude-fable-5` and `claude-fable-5-1`. A successful status does not show that the earlier reasoning was used, since that part depends on the direction.